**One key per subdomain, with no list syntax**

Someone used to other YAML configs may be tempted to write each upstream as a dashed list item. The proxy for MCP tunnels on Claude Platform (research preview) expects plain `subdomain: URL` pairs instead. The pair `echo: http://hello-mcp:9000`, for instance, forwards traffic for `echo` to the sample MCP server on port 9000, and your own servers can replace it or sit beside it. All of these pairs go directly under `routes` in `config/mcp-proxy.yaml`.